Kwame writes a design proposal every few weeks. Each time, he re-attaches the same template, pastes in the same review checklist and explains again how his team likes documents written. Last month he forgot the checklist, and a reviewer noticed.

Creating a project in Claude Cowork addresses the repetition. Kwame creates a project from his RFCs folder, the folder where his team's requests for comments live. The RFC template, the review checklist and the team's writing conventions then stay attached. For an individual proposal, he still gathers its own material, such as his notes, related past RFCs and the service's architecture diagram, into a working folder and points Claude at it.